**Q: We're building create, read, update and delete tooling for Zoom Whiteboard projects. What's the scope for each operation, including listing them?**

The granular OAuth scopes reference in the partner-built Zoom plugin (Anthropic's knowledge-work-plugins repository) maps each Whiteboard project endpoint to its permission string:

- Create a new project: `whiteboard:write:project`
- Get a project: `whiteboard:read:project`
- Update project basic information: `whiteboard:update:project`
- Delete a project: `whiteboard:delete:project`
- List all projects: `whiteboard:read:list_projects`

All five also appear with an `:admin` suffix, for example `whiteboard:delete:project:admin` and `whiteboard:read:list_projects:admin`. Note that listing has its own scope name, `list_projects`, distinct from the `project` scope that fetching a single project uses.